After a rollback to the old certificate authority (CA) on an MCP tunnel in Claude Enterprise, some proxy, possibly one on an added host, might still serve a certificate from the CA that was abandoned. A leak check accounts for this. When that possibility exists, the list of CAs that the engineer prepares for the Owner's comparison also carries the new CA's fingerprint.